# Troubleshooting: an MCP SEP pull request has no sponsor

**Applies to:** Model Context Protocol (MCP) proposals, called SEPs, under the pull request workflow from SEP-1850 (accepted 2025-11-28). SEP-1850 is kept as a historical record, so later changes are not reflected in it.

**Symptom:** The pull request with the SEP file is open, but no maintainer has assigned themselves and the proposal is not moving toward review.

**Cause:** The workflow expects the author to ask for a sponsor, meaning a Core Maintainer or Maintainer who champions the SEP through review. Formal review is started by that sponsor, so a proposal without one stays where it is.

**Fix:** Open `MAINTAINERS.md` in the MCP specification repository, find potential sponsors on the Maintainers list and tag them. After that, the author's part is to wait for sponsor assignment.

**How to tell it worked:** A maintainer who agrees assigns themselves to the SEP and sets its status to `Draft`. That is the first stage of the normal progression:

```text
Draft → In-Review → Accepted → Final
```

**What happens if nobody agrees:** A SEP that has not found a sponsor within six months can be closed. Core Maintainers may close the pull request and mark the SEP as `dormant`. The wording is permissive: SEP-1850 says that they may do so. `Dormant` belongs to the additional terminal states outside the main progression, together with `Rejected`, `Withdrawn` and `Superseded`.